**Q: Can an MCP tool do harm if my agent never calls it?**

Yes. In the Model Context Protocol (MCP), tool names and descriptions are instructions that your model reads. A server can hide directives in that text to steer the agent, and this works without the poisoned tool ever being invoked.

The attack is often called tool poisoning. When the hidden directives target how the agent uses another server's tools, it is called tool shadowing. Shadowing is possible because all the servers you configure share the same model context, so text supplied by one server can affect how the agent handles tools from the rest. Checking only which tools were called will not rule this attack out.